Which way of controlling context cuts the bill when an agent run is long? Anthropic tested three on the long version of its issue-triage job with Claude Sonnet 5, starting from $1.09 USD a run with prompt caching, image resizing and tool search already on. Two of them saved money: 39% came from the prune and 32% from compaction. The third moved cost up by 4%, inside the 10% band that the measurement treats as no change, and that one was context editing. These are three-run means at list prices from August 19, 2026.